# Reply to a teammate: "It worked once, then every refresh got a 401"

You wrote that your batch job authenticates to the Claude API with Workload Identity Federation, that the first call to `POST /v1/oauth/token` returned a token, and that later ones return `401` `authentication_error`. You also asked how to get more detail out of the response. There is none to get. The message is deliberately fixed at `Authentication failed`, whichever check rejected the assertion (the JWT your identity provider issued).

Open the authentication history in the Claude Console instead: https://platform.claude.com/keys/workload-identity?tab=history. For recent attempts it lists the issuer and rule that were evaluated, the JWT claims that were inspected, and the validation step that failed. That is usually enough.

My guess is that your entries say `jti_reused`. An assertion that carries a `jti` claim can be exchanged only once. If your refresh rereads a token that has not been rotated yet, or a retry loop resends the same JWT, the second exchange counts as a replay and is refused. The fix is to mint a fresh assertion for each exchange.

You can see whether your tokens carry `jti` by decoding the payload of the one you sent:

```bash
jq -rR 'split(".")[1] | gsub("-";"+") | gsub("_";"/") | @base64d | fromjson' <<< "$JWT"
```

The same output lets you compare the other claims with the issuer and rule configuration. While it is on screen, read the three time claims. `exp` must lie in the future, and `nbf` and `iat` must lie in the past, with 30 seconds of allowed skew. An unrotated token will eventually fail on `exp` as well, and a drifted clock on the workload host can get an otherwise valid token rejected, so check the host's time too.